**Why a memory may go unsaved in the Claude tab**

Two outcomes can keep something out of Claude's memory in the Claude tab of a third-party (3P) Claude Desktop deployment. The content may be rejected on review, or, when `skillScanningEnabled` is `true`, the review may have been impossible to carry out. Administrators may also see added token use, because every save is reviewed as many as two times on one of the organization's most capable models. These effects come from the automatic safety check of memory that v20.12914.0 brought on 2026-12-31.